A grant writer's technical partner has built an agent that drafts funding applications. Whenever he asks the agent to check its own draft, he worries that it simply agrees with the reasoning that produced the draft.

Outcomes in Claude Managed Agents separates the writing from the judging. The developer writes a rubric describing what success looks like, and the agent works toward it. A separate grader then evaluates the output against those criteria in its own context window, so the grader isn't influenced by the agent's reasoning. When something isn't right, the grader pinpoints what needs to change and the agent takes another pass. For the funding applications, he would put the requirements of a finished draft into the rubric and let that loop run. Outcomes was in public beta as of Anthropic's May 19, 2026 announcement.